# User-loaded code outside the sandbox

Some code in a Code session of Claude Desktop on third-party (3P) runs outside the sandbox and is loaded by users themselves. An administrator setting limits for sessions in Code, the app's embedded Claude Code interface, should account for it and has the option of stopping what users install from loading. This user-loadable code is called a mod.